Landscaping contractors subscribe to a quoting tool that drafts their estimates with Claude in Microsoft Foundry. The tool's lone backend developer wants Anthropic to associate the company's Azure setup with its Anthropic organization, and she has already looked up the subscription ID and directory (tenant) ID to type into a form.

She should leave the form alone. Anthropic's Verification Portal has self-service steps for linking a cloud account, and they cover Azure subscriptions, but this case is an exception. When a company's own customers use Claude through its product on Claude in Microsoft Foundry, the company doesn't link the Azure subscription itself. Its Anthropic account team links the Foundry organization instead.

The contractors are her customers and they reach Claude through her product, so her next step is to contact the account team. The caution matters because a linked cloud account is something she couldn't unlink on her own.